**ECONNRESET and EPROTO errors on an MCP tool call**

Two Claude Code messages report that the connection for an MCP (Model Context Protocol) tool call failed before the tool returned an answer:

- `closed (ECONNRESET) before tool "<tool>" answered`
- `failed with a TLS error (EPROTO) before tool "<tool>" answered`

Neither message says whether the tool did its work. Check whether the tool call ran before you retry it.